**Q: Listing the effort options for a dropdown in our Claude playground: low, medium, high, xhigh, max, adaptive. Did I get them all?**

Remove `adaptive`. It is a thinking mode, not an effort level, and it should never be passed as an `effort` value. The Claude API has two separate controls here. The `thinking` parameter determines whether Claude thinks in thinking blocks before it answers. The `effort` parameter, set through `output_config.effort` in the Messages API, determines how much work Claude puts into the entire response. They do interact: in adaptive mode, the effort level influences how often and how deeply Claude thinks. Your playground should show them as two settings. Check the remaining levels per model too; Claude Sonnet 5.5, for instance, supports all five.